**We'd like to tie our External Storage bucket to one user profile. How does that work in Terraform, and could we switch profiles down the line?**

Set the optional `user_profile_id` argument on the `anthropic_beta_external_storage` resource of the Anthropic Terraform provider. That binds the storage to the user profile you name, with two consequences: the storage can then be attached only to Workspaces that have that profile, and the bucket's setup has to name the same ID. Switching later isn't possible on the existing storage. If you change `user_profile_id` in your configuration, Terraform replaces the resource by destroying and re-creating it, and that fails while the storage is in use, since the API refuses the delete.